**My audit of our Claude prompt-comparison eval turned up a mixed bag of issues. I was going to list them in the order I found them. Is that fine?**

Order them by severity instead. Open with the problems likely to make the numbers actively misleading: infrastructure errors scored as failures, "no answer" conflated with "negative", reachable ground truth, gold answers derived from a model under comparison, a split selected by score, a noise floor larger than the effect sought, or a non-deterministic judge.

After those come the issues that add noise or limit how far the results generalize without flipping conclusions. The dividing question for each finding is whether it could point the reader to the wrong model, prompt or configuration. If it could, it goes in the first group.